**So I'm new to this and want my Zoom Video SDK bot to run in Docker. There's obviously no sound card in the container, so how does audio even work?**

You supply virtual devices. Docker and other headless environments have no audio devices, so an app built on the Zoom Video SDK for Linux needs a virtual audio speaker and a virtual audio mic there. The video-sdk/linux skill of the Zoom plugin, in Anthropic's knowledge-work-plugins repository, shows them assigned on the session context:

```cpp
session_context.virtualAudioSpeaker = new VirtualSpeaker();
session_context.virtualAudioMic = new VirtualMic();
```

Timing matters: set both before joining the session.